**Q: For a speaker-style layout in the Zoom Video SDK, I figured every tile should be rendered at the same quality. Is that what the Zoom plugin's example does?**

It isn't. The `SpeakerView` class in the custom video guide of the partner-built Zoom plugin for Claude gives the active speaker and the others different settings. The speaker is drawn large at 1280x720 with quality 4, the top of the 1-to-4 scale, while everyone else goes into a thumbnail strip at 160x90 with quality 1.

```javascript
setActiveSpeaker(userId) {
  if (this.activeSpeaker === userId) return;
  this.activeSpeaker = userId;
  stream.renderVideo(this.mainVideo, userId, 1280, 720, 0, 0, 4);
  this.updateStrip();
}
```

The first line returns early when the incoming user is already the active speaker, so nothing is redrawn in that case. Otherwise the main video changes and `updateStrip()` redraws the thumbnails.